**I saw a prompt cache miss when we first turned on adaptive thinking for Claude Sonnet 4.6. Is that a one-way cost, or do I pay it again if we return to a thinking budget?**

You pay it in both directions. The Claude API treats the thinking settings as part of the cached prompt, so changing them changes what the cache has to match. These are the two settings, written as Python SDK arguments:

```python
# Adaptive thinking
thinking={"type": "adaptive"}

# Extended thinking, with a fixed budget
thinking={"type": "enabled", "budget_tokens": 10000}
```

Your first request after adopting the adaptive setting missed the cache, and the next request after restoring `budget_tokens` will miss it too. Claude Opus 4.6 behaves the same way. Restore the budget between turns, and remember that extended thinking is deprecated on both models. Claude 4.7 and later models reject `"enabled"`, so they can't be rolled back at all.